**Q: We're an Enterprise organization and I keep hearing about a "unified" Claude. Is there anything written for admins on managing it and keeping it secure alongside Cowork?**

Two resources cover this. For setup and administration, the Help Center has the article "Set up and manage the new unified Claude experience for your Enterprise organization." For security, there is a guide titled "Claude Cowork and unified Claude security best practices," which addresses both Claude Cowork and unified Claude. Both are linked from the reference list on Claude Academy's "Set up and govern Cowork" page.